# How to handle 402s on `/v1/chat/completions` with linked billing

On `/v1/chat/completions`, the Claude API leaves out the specific linked billing error code. Linked billing is a beta of Claude Platform OAuth that bills requests to a customer's organization. Here `error.code` holds only the type, such as `billing_error`, so `linked_organization_spend_limit_reached` and `linked_organization_billing_unavailable` look alike, and you follow the fixes for both.

**Step 1: watch the stream's last line.** When `linked_organization_billing_unavailable` cuts a streamed reply, the status is already `200`. The final `data:` line holds an OpenAI error object with `billing_error` in `error.code`, and `[DONE]` never follows. This Python function reads the raw lines:

```python
import json

def was_cut_for_billing(lines):
    data = [l[len("data:"):].strip() for l in lines if l.startswith("data:")]
    if not data or data[-1] == "[DONE]":
        return False
    error = json.loads(data[-1]).get("error") or {}
    return error.get("code") == "billing_error"
```

On `/v1/messages`, the same cut is an `error` event carrying the code in `error.details.error_code`, which the SDK's `402` class misses.

**Step 2: record costs correctly.** The cut reply is billed to nobody. A step that finished earlier, such as Claude's turn before a web search, is charged to the customer.

**Step 3: for an HTTP `402`, send the customer to the Claude Console.** Someone with the Admin or Billing role reviews the cap for your app under Linked platforms (it replaces the default cap for all linked platforms), the monthly limit under Spend limits, and the credit balance on the Billing page. They should also check their account and billing status with Anthropic.

**Step 4: allow for the testing ceiling.** An app that isn't live can't have a cap above $50 USD, so a refusal at that amount holds until the next month starts (UTC).

Log the `x-request-id` header for each refusal.